The full-detail system prompt text asks Claude Opus 5.6 to let the body of a document run as long as the material needs and to omit no points. It addresses an uncommon problem: Claude Opus 5.6 is more concise than Claude Opus 5.5, and in rare cases too terse for detailed work such as legal review. In Anthropic's testing it made legal work more complete, while legal and research responses grew 25–35 percent longer and 15–25 percent more expensive. Add it only where more detail is needed, not by default.